The operations manager of a small web agency has been handed a GitLab token by a developer, along with the request to "plug it in so Claude can see our issues." He administers the organization but doesn't know where the token goes.

It goes into a Claude Tag connector, which an admin adds in these steps:

1. Go to **Organization settings > Claude Tag > Claude's connectors**.
2. Click **Add**.
3. Select **GitLab**.
4. Paste the token, which starts with `glpat-`.
5. Click **Connect** to save the connector.

Two things need attention before the last click. For self-managed GitLab, he adds the instance's hostname under **Allowed websites** on the form's **Advanced** tab. Also, the first credential added for a service from this tab is on in every workspace and channel as soon as it's saved, so any narrower reach should be considered first.